**Q: I've administered projects where every tool ended up with its own idea of who's allowed to approve what. Does MCP's infrastructure effort address that kind of drift?**

It does, as an explicit measure of success. The Model Context Protocol (MCP) Infrastructure Working Group lists among its success criteria that the same roles and approval rules are applied consistently across supported systems. The criterion is scoped to supported systems.

The group applies those roles and rules but doesn't write them. Project governance defines who can do what, and deciding who holds a role or changing approval requirements falls outside the Infrastructure Working Group's scope. Its job is to have each supported system carry out the same governance decisions.